**Q: I'm writing error handling for Skill uploads on the Claude API. Is the HTTP status all I get, or is there something more specific to branch on?**

There is a more specific value. The Create Skill endpoint, `POST /v1/skills`, puts its error code in `error.details.error_code` of the response body. Five codes come with HTTP status 400:

- `claude_code_key_creator_not_member`
- `cmek_key_disabled`
- `cmek_key_network_blocked`
- `organization_on_hold`
- `storage_quota_exceeded`

One code comes with HTTP status 503: `cmek_context_unavailable`. Because five different conditions share status 400, the code is what tells them apart. Keep a fallback branch as well, since this endpoint, like any Claude API method, can also return the general HTTP errors.